A podcast-notes startup keeps a spreadsheet that forecasts its Claude bill. The rates in it date from Claude Fable 5.1, and the developer is about to upgrade. In a typical month the app uses 50 million uncached input tokens, 10 million output tokens, and 200 million prompt cache read tokens.

Prices in USD per million tokens are:

| | Claude Fable 5.2, Claude Mythos 5.2 | Claude Fable 5.1, Claude Mythos 5.1 |
|---|---|---|
| Input | $8 | $10 |
| Output | $40 | $50 |
| Prompt cache reads | $0.20 | $0.25 |

With the same token counts, those three lines come to $400 + $400 + $40 = $840 on Claude Fable 5.2, against $500 + $500 + $50 = $1,050 on Claude Fable 5.1. Cache read prices differ by model, so the $0.20 figure belongs to the two 5.2 models and shouldn't be copied to other rows.